**There's no tree size field in the inclusion proof JSON from Anthropic's transparency log. Where do I get it?**

It is inside `checkpoint`. `GET /v1/compliance/transparency_log/inclusion`, part of the Access Transparency transparency log (beta), returns four fields:

- `type` is always `transparency_log_inclusion_proof`.
- `leaf_index` is the event's position in the log, echoed from your request.
- `hashes` is an array of base64 sibling hashes forming the audit path, ordered from the leaf up to the root.
- `checkpoint` is the latest signed checkpoint, the statement that commits to the log's entries and the one this proof verifies against.

The checkpoint's body lines are the origin, the tree size in decimal and the base64 root hash, so the size is on the second line. Verify the proof against this checkpoint.